The credentials check in the Zoom plugin's Meeting SDK Android runbook lists what an integration needs. First come the Meeting SDK app credentials, the Client ID and Secret. Next is a Meeting SDK signature/JWT generated by the backend. Last are the meeting identifiers, `meetingNumber` and the password, plus a ZAK, the credential used for host start flows, when needed. The runbook is part of the partner-built Zoom plugin for Claude.